Before sending Claude API requests from Python, look at how the API key is scoped. A personal key or service account key that is scoped to the organization calls for one more piece of information on the request: the ID of the workspace. The Anthropic Python SDK has a per-request option for choosing the workspace, and the header in which the ID travels is `anthropic-workspace-id`.